The 30-day back-end deletion of conversations that Anthropic describes for Claude Free, Pro and Max should not be assumed to hold for every Anthropic product, because that description is limited to consumer plans and to Claude Code used from accounts on them. A company asking whether Anthropic can delete data sent through a business product needs a different, separate article. The products handled there are the commercial ones, including Claude for Work and the Anthropic API.